Code that reaches Claude on Amazon Bedrock (bedrock-runtime) has to call InvokeModel if it wants to pick up a paused turn, since Converse doesn't support that. Workloads in AWS GovCloud cannot resume turns this way on either bedrock-runtime or Amazon Bedrock, where the capability is otherwise in beta. A third AWS route exists as well: Claude Platform on AWS has the same capability in beta. The feature in question is Resumable Messages.